Two different HTTP needs come up for Go applications using the Claude API: adding middleware to requests, and swapping out the `http.Client` that the Anthropic Go SDK uses by default. Each need has its own option. Request middleware is added through `option.WithMiddleware`. A replacement client, such as `&http.Client{}`, is handed to the SDK through `option.WithHTTPClient`, as in `option.WithHTTPClient(&http.Client{})`.